# Questions about file activities in the Compliance API

These answers apply to the activity feed returned by `GET /v1/compliance/activities`.

**Which activity shows that someone looked at a file in Claude.ai?**
The `claude_file_viewed` activity (the ClaudeFileViewed object) records it. A file downloaded by its file ID is also recorded under this type, not as `claude_file_exported`.

**How is the viewed file identified?**
The `claude_file_id` field is required and holds a value like "claude_file_01HX...". Three related fields, `claude_artifact_id`, `claude_project_id` and `filename`, are optional and can be null, so use `claude_file_id` as the key in any lookup.

**Can a `claude_file_text_extracted` activity be matched to a view by file ID?**
No. That activity is recorded when text was extracted from a user-added file that had a Microsoft Purview sensitivity label. The original file is not kept, so the record names no file. What it carries is `purview_sensitivity_labels`, an object describing the label read.

**The label object has `type` `"not_applicable"`. Is this a format that cannot be labeled?**
The value does not say so. It means only that labels are not read from this type of file. A file of that type might be able to hold a label, or might not.

**What does `"unreadable"` indicate, and how is it different?**
Here the obstacle is the particular file: because of the file itself, no label could be read. Damage is one cause, and an older Office format such as .doc is another. A .doc file is therefore an example of `"unreadable"`, while `"not_applicable"` covers file types that are never read for labels.

**Does the absence of a `claude_file_text_extracted` record mean a file had no label?**
It does not, because the labels of some files are not read.